Site supervisors at a construction firm dictate requests into an assistant and often leave out the engineer's license number. Kwame, who built the tool behind it, wants well-formed input but has to decide what the call should hold when the number was never mentioned.

Strict tool use in the Claude Messages API (`strict: true` on the tool definition) controls the shape of the input. It can't supply a fact the request never gave. A nullable field, one whose schema accepts null, gives Claude a valid way to leave the value empty. In a Python Pydantic class it looks like this:

```python
pe_license_number: str | None = Field(pattern=r"^PE-\d{5}$")
```

In a Claude Academy demo recorded in September 2026 on Claude Haiku 4.5 (`claude-haiku-4-5`), 28 of 100 requests never mentioned a license, and all 28 came back with null for this field. Results may differ on newer models.